The CAIS onboarding rules in Anthropic's Claude for Financial Advisors plugin cover the case where the example fails. If CAISey, CAIS's assistant, says its material doesn't cover the question "What is an interval fund, and how do its repurchase windows work?", there is nothing to show the new advisor. The rules note that CAISey has answered that way where CAIS held no CAIS IQ content, CAIS IQ being CAIS's education content.